A board-game publisher has Claude synthesize a corpus of rule explanations, and a help bot is scored on answers drawn from it. The developer generated the corpus once as a reference and has compared every prompt edit with that one copy.

This habit can make an eval hill-climb, the repeated edit-and-rescore loop on a Claude app, uninformative. In one climb, rescore noise on the train mean was near ±1.4, yet three builds of the same prompt spanned ~7 points. Every edit had been compared against a single baseline build, and the loop could not tell any of them from the default.

The publisher's reference corpus may likewise be a lucky or unlucky draw. The `/claude-api hillclimb` workflow calls for rebuilding the baseline two or three times with the prompt unchanged before round 1. Each build is scored identically, and the spread becomes the floor that an edit must clear.